Two identity-related checks follow a Terraform deployment of the Claude apps gateway on AWS ECS Fargate, as listed in the module's README in anthropics/claude-code. The hostname aliased to the internal load balancer has to match what `gateway.yaml` gives as `public_url`. The Okta OIDC web app, which serves as the gateway's identity provider app in this example, must also have the gateway's callback registered, and that callback is `<public_url>/oauth/callback`.